A contractor inherits a client's mobile codebase and is asked to get alerts showing up on phones. He has barely looked at the project and is not yet sure what framework it uses. With the OneSignal plugin for Claude Code, he can point Claude at the project and leave the platform question to it. Claude detects the platform, then installs and initializes the OneSignal SDK, and sets up the push credentials. Finally it proves that the integration works by sending a real test notification to his device. That last step gives him something he can see for himself: a message on the phone in his hand. The sequence of detection, installation, credentials and test starts once he installs the plugin and tells Claude what he wants done.